Anthropic's web search and web fetch tools, in the versions released on February 17, 2026 for use with Claude Opus 4.6 and Sonnet 4.6, automatically write and execute code that post-processes query results. This step is called dynamic filtering. Claude no longer has to reason over full HTML files: it can filter the search results before loading them into context, keeping only what is relevant and discarding the rest.